Sometimes all you hold is an ID like `"file_011CNha8iCJcU1wXNR6q4V8w"` from the Claude Files API, and you need to know the file's name or MIME type. In Python, pass that ID to `client.files.retrieve_metadata` and read `filename` and `mime_type` from the object that comes back. No beta header is sent, SDK 0.124.0 is the minimum version, and neither Amazon Bedrock nor Google Vertex AI supports the Files API.

```python
import anthropic

client = anthropic.Anthropic()

file_id = "file_011CNha8iCJcU1wXNR6q4V8w"
info = client.files.retrieve_metadata(file_id)
print(info.filename, info.mime_type)
```